The Claude Enterprise Analytics API includes cost and usage endpoints that have legacy status. They take an Analytics API key and are available to Claude Enterprise (claude.ai) organizations. Claude Console (Claude Platform) organizations cannot call them. These endpoints are distinct from the Usage and Cost Analytics API, a beta API that Claude Enterprise organizations also call with an Analytics API key.